The High-Volume Meeting Platform use case in the Zoom plugin for Claude (partner-built, in Anthropic's knowledge-work-plugins repository) lists four resources it depends on. The primary skill is rest-api, at `../../rest-api/SKILL.md`. Events are handled through the webhooks skill, `../../webhooks/SKILL.md`. Auth and the token broker come from the oauth skill, `../../oauth/SKILL.md`. For deep implementation detail it points to `../references/distributed-meeting-fallback-architecture.md`. These paths are relative to the use case file in `skills/general/use-cases/`.